Three engineers maintain a smart-home voice hub. One builds the tool list from whichever devices answer first, another rewrites the system prompt each turn with the current thermostat reading, and the third wonders why repeated requests never reuse earlier work.

All three problems trace back to how prompt caching operates in the Claude API: it compares an exact prefix, and any changed byte invalidates whatever comes after. A cache-friendly design for their TypeScript service therefore has three parts. The system prompt stays frozen, byte for byte. Tools are always sent in one deterministic order. Volatile content, such as the thermostat reading, is placed deliberately after the stable material, for example in the latest user message. With that layout, `cache_control: { type: "ephemeral" }` on `client.messages.create` has a stable prefix to match on the next call.